Two file formats cover all the work of adapting Anthropic's plugin for financial advisors. Skill instructions, agent definitions and provider notes are written in Markdown, and files such as `.mcp.json` and `.claude-plugin/marketplace.json` are JSON. According to its CONTRIBUTING.md, those two formats account for everything in the repository of Claude for Financial Advisors, a plugin of ready-to-run workflows for Claude Cowork.